**Briefing: Notion's several skills on one MCP connection**

**Subject.** Anthropic's article "Extending Claude's capabilities with skills and MCP servers" (December 19, 2025) cites Notion as a demonstration that multiple skills can be built for a single MCP server. Model Context Protocol (MCP) connects Claude to third-party tools, and skills teach Claude how to use those tools well.

**What the connection supplies.** Anthropic describes MCP as extending what Claude can access and use. Searching Notion pages is one of its examples of real-time data access, alongside reading Slack messages and querying databases. MCP is also the recommended choice for actions in external systems, such as creating GitHub issues, updating project management tools and sending notifications.

**What the skills supply.** In Anthropic's account, skills hold knowledge that would otherwise remain in someone's head or need explaining afresh each time a new person joins the team. Notion has separate skills for four kinds of work:

- meeting prep
- research
- knowledge capture
- spec-to-implementation

**Why the arrangement matters.** Asked whether several skills can be built for one MCP server, Anthropic answers yes and explains that a skill can enhance the value obtained from a single MCP connection. In the Notion pattern, one connection provides the access while each of the four skills covers its own kind of task.